Two failed attempts at research mean that an advisor's meeting prep doc goes without its research block, with the reason given in chat. The first failure, whether an error, a refusal at the concurrent-subagent limit, a dispatch that never returned or a `CANNOT CALL` reply, earns exactly one more dispatch, using corrected tool names if those caused the problem. Claude is barred from taking over and reading the research platform directly, even though it would finish other failed reads inline. Anthropic's Claude for Financial Advisors plugin sets this out in its pre-meeting skill.